BIOE 395, a course taught at Stanford University, is credited as a basis in one of the skills Anthropic publishes for life science researchers. The credit appears directly beneath a citation of "Problem choice and decision trees in science and engineering," the paper that Fischbach and Walsh published in Cell in 2024. The skill carrying both the course credit and the citation is scientific-problem-selection, in the bio-research plugin of the knowledge-work-plugins repository.